Stefan Mandaric, co-founder and CTO of the AI-native law firm Moritz, asked Claude Tag to recommend use cases for each team. According to Anthropic's November 2026 Claude Tag guide for startups, fifteen minutes later Claude had read the firm's Slack channels, Linear issues, Notion SOPs, Drive and Metabase dashboards, and had published 25 use cases. Mandaric said: "18 of 25 worked with no further setup. That became our rollout plan."